Consider a Messages API request that pins the model to a single named tool:

```json
"tool_choice": {"type": "tool", "name": "get_weather"}
```

Sent to Claude Fable 5.2, it fails with a 400 `invalid_request_error`. Loosening it to `{"type": "any"}` doesn't help, because that value is rejected with the same error. Switch to `{"type": "auto"}`. Both rejected settings belong to a feature that Claude Fable 5.2 lacks, called forced tool use.